The replay evaluation in Anthropic's On-Call Kit, defined in `eval/replay.md`, grades the kit's incident playbooks. It singles out one trigger as "the one teams forget": re-running after major infrastructure changes, such as a migration, a replaced tool or a new architecture. For that run, the test incidents should come from after the change. The stated reason is that playbooks rot when the system changes underneath them, even if no one edited a word.